When tailoring how Claude Desktop on 3P looks, an administrator using the Admin Console can reach most Appearance settings but not all. The organization banner is `banner`, the announcement is `organizationAnnouncement`, the status line is `sessionStatusLine` and the display name is `deploymentDisplayName`. Hiding feature announcements uses `disableFeatureDiscovery`, hiding configuration deprecation warnings uses `disableConfigDeprecationWarnings`, and end-user attribution uses `endUserAttribution`. The logo and the display subtitle are not marked as working with the Admin Console; their keys are `deploymentLogo` and `deploymentDisplaySubtitle`.